The **Model** setting in Claude Tag (Claude in Slack) chooses the model that new channel sessions in a scope start on. A scope is a channel, a workspace, or the whole organization. At organization level, the setting is the **Model** row on the main `claude.ai/admin-settings/claude-tag` page. For a workspace or a channel, open the **Channels** tab under **Claude's access**, go to that scope's page, and look on its **General** tab.